`mcp_tools_enabled` is one of the personal settings whose changes are recorded in the `claude_user_settings_updated` activity of Anthropic's Compliance API feed (`GET /v1/compliance/activities`). Its `previous_value` and `current_value` fields are not guaranteed: either can be null or absent. When the activity's `organization_id` is null, both values are always null, so the entry shows that the MCP (Model Context Protocol) tools setting changed without showing the values before and after.